`gl-reconciler` is a Claude Managed Agent template in the financial-analysis vertical of Anthropic's `anthropics/financial-services` repository. It finds breaks, traces their root cause and routes them for sign-off. Its steering event, the message that directs the session, asks for the general ledger (GL) to be reconciled against a subledger:

```
Reconcile GL vs subledger, trade date <D>, classes: <list>
```

The three leaf workers serving as its subagents are reader, critic and resolver, and resolver alone has the `Write` tool.